**Which endpoint does `ant beta:agents list` call?**

*I want to match the CLI command to the underlying HTTP call. What method, path and host does it use?*

Run the command with `--debug`, which makes the `ant` CLI print the HTTP request and response to stderr:

```bash
ant --debug beta:agents list
```

The trace opens with these lines:

```text
GET /v1/agents HTTP/1.1
Host: api.anthropic.com
```

So listing agents is a `GET` request to `/v1/agents` on the Claude API host `api.anthropic.com`. The path has no `beta` segment. The `beta:` prefix belongs to the CLI's command name, because agents are a beta resource, and the CLI sends the matching `anthropic-beta` header with the request.